A script that administers memory stores for Claude Managed Agents on Claude Platform on AWS needs an IAM action for each kind of call. Making a store with `POST /v1/memory_stores` requires `CreateMemoryStore`, while `GET` on the same path requires `ListMemoryStores`. At `/v1/memory_stores/{id}`, the `GET`, `POST` and `DELETE` methods map to `GetMemoryStore`, `UpdateMemoryStore` and `DeleteMemoryStore` respectively. If the script archives a store through `POST /v1/memory_stores/{id}/archive`, its policy must grant `ArchiveMemoryStore`.